**From a retrieved passage to a content block in Go**

Once a Go program has a retrieved passage with its source and title, it needs a value that can go into a Claude API message as a `search_result` block. The Anthropic Go SDK expresses this as a union value in two layers. The inner layer is the struct describing the passage, and the outer layer is the content block union that points to it:

```go
result := anthropic.SearchResultBlockParam{
    Source:  "https://docs.example.com/billing",
    Title:   "Billing",
    Content: []anthropic.TextBlockParam{{Text: "Invoices are issued monthly."}},
}
block := anthropic.ContentBlockParamUnion{OfSearchResult: &result}
```

The wrapper is `anthropic.ContentBlockParamUnion`, and the field that selects this variant is `OfSearchResult`.